After giving a whole department access to AI tools, Henrik, a regional bank's IT director, finds that little has changed in how work gets done. He had assumed that handing out access would be enough and now wants a way to see what is missing.

Claude Academy's "Building AI-fluent organizations" gives him a framework. It names three levers that drive organizational transformation with AI: the mindsets people hold, the AI-related skills they can use on complex tasks, and the access they have. Henrik has pulled only the third. To find the gap, he can ask what his staff believe about AI and whether they have skills they can apply to complex tasks. The resource is part of the Claude Academy collection "Building effective human-agent teams".